# Decision guide: two ways to connect a Claude-built app back to Claude

An artifact is an interactive app that Claude builds in a conversation. Suppose yours is a bucket list in which you save life experiences, and you want Claude's help with the saved items. Two designs serve different needs.

**Have the artifact call Claude when the answer belongs inside the app.** Artifacts are not limited to static content. They can call Claude directly to analyze what has been saved, produce personalized suggestions, write custom text or react to what the user is doing. To request this, tell Claude to "embed AI in the app" or "have the app call Claude."

A "Surprise me with something new" button is a typical case. Tapping it sends the saved experiences to Claude, which proposes one the user hasn't considered that matches the patterns in their choices. The app also shows Claude's reasoning. Claude generates the recommendation at that moment, and no fixed logic produces it.

**Have the app write a prompt when the work belongs in a new chat.** A "Make this happen" button on each saved card can display a ready-to-use prompt, already filled in with the experience name and the user's description. The user copies it into a new Claude chat and asks for help researching and planning.

| Need | Ask Claude for |
|---|---|
| A fresh suggestion shown in the app | A button that calls Claude |
| Research on one saved item in a separate conversation | A button that generates a prompt to copy |